**Q: I administer Claude Code for our team. We set `allowManagedHooksOnly`, and we also force-enable a few plugins through managed settings. Do the hooks inside those plugins run?**

They do, starting with Claude Code 2.1.101. That release improved plugin hooks so that hooks from plugins force-enabled by managed settings run when `allowManagedHooksOnly` is set. The condition matters: the change covers plugins that managed settings force-enable. In your setup, the plugins you turned on through managed settings meet that condition, so their hooks run with `allowManagedHooksOnly` in place.